**How to run a browser agent in Python with a provider's driver**

This procedure uses the browser toolset class in the Anthropic Python SDK, which is in beta. A driver is the object that operates the browser for Claude. The recommended way to begin is with a driver that a provider publishes, because the agent then needs only a few lines of code.

First, choose a provider and set up its package as that provider's docs describe. In the code below, `example_browser_provider` and `ExampleBrowser` are made-up names; substitute the real package and driver class.

```python
from anthropic import Anthropic
from example_browser_provider import ExampleBrowser  # made-up provider

client = Anthropic()
with ExampleBrowser() as browser:
    runner = client.beta.messages.tool_runner(
        model="claude-opus-5-6",
        max_tokens=1024,
        tools=[browser],
        messages=[
            {"role": "user", "content": "Open example.com and tell me its heading."}
        ],
    )
    for message in runner:
        print(message)
```

Second, look at the `tools` argument. The entry is the driver instance itself, written `tools=[browser]`.

Third, iterate over the runner. `client.beta.messages.tool_runner` runs the agentic loop, the cycle of tool calls and results, and the `for` statement prints each message it yields.

Finally, plan the driver's lifetime. The tool runner never closes the toolset, so closing it is your job; the example scopes the driver with a `with` statement. Because a finished run leaves the toolset open, you can start further runs inside the same block and pass the same `browser` to each.